One shared ceiling of 256 MiB covers buffered request bodies plus response queues, summed over every connection. Below it, each connection gets 1 MiB of data queued toward the client. The request-body bound for a connection depends on the runtime: 4 MiB on Bun, and on Node whatever Node's own backpressure allows. These buffer limits are those of `srt-proxy`, which runs the Anthropic Sandbox Runtime HTTP proxy without a sandboxed child.